**I'm writing a typed model for the response I get when I cap one Claude Enterprise member's spend. Which fields should it have?**

Model eight fields. In the Spend Limits API (Claude Enterprise only), `POST /v1/organizations/spend_limits` sets a per-user override and answers with an object containing `type`, `id`, `created_at`, `updated_at`, `scope`, `amount`, `currency`, and `period`:

```json
{
  "type": "spend_limit",
  "id": "spl_01RsTuVwXyZaBcDeFgHiJk",
  "created_at": "2026-05-11T10:02:44Z",
  "updated_at": "2026-05-11T10:02:44Z",
  "scope": { "type": "user", "user_id": "user_01AbCdEfGh" },
  "amount": "75000",
  "currency": "USD",
  "period": "monthly"
}
```

Type `amount` as a nullable string in minor currency units, so `"75000"` here is $750.00. Although `monthly` is the only supported period, treat `period` as an open set. The call itself requires an Enterprise Admin API key with `write:spend_limits`.